A platform lead at a logistics company has traced slow checkouts to three separate services that all need to change together. Pasting one function into a chat window won't cover it, and she wants proof afterward that the fix helped.

Anthropic's October 6, 2025 article "Optimize code performance quickly" points to Claude Code for this case. It recommends Claude Code, an agentic coding tool that runs in the terminal, when performance issues span multiple files, require coordinated changes across services, or need automated testing to verify improvements. Her problem meets all three conditions. The article reserves Claude.ai, the browser interface, for investigating a specific slow function or getting quick analysis without setup. To begin, she installs the tool and launches it inside the project:

```
npm install -g @anthropic-ai/claude-code
claude
```